**Briefing for account teams: what Draup for Sales holds on a single company**

*Subject.* Draup for Sales is Draup's plugin in the Claude marketplace for B2B sellers. This briefing covers three categories of its data on one account (a company being researched), its account-level tools and its terms of access.

*Profile and financials.* The plugin describes the company's business and where it operates. Its figures include revenue, IT spend and R&D spend, with revenue also split by region and by business unit.

*People.* Under the heading of buyers, the plugin identifies key executives, the function each one holds and their influence over budget. Executives who have recently joined or left are reported as well.

*Technology and providers.* Two kinds of supplier relationship are covered. Technology data lists the products in use at the account and gives dated technology adoptions. Outsourcing and deals data names the account's service providers and the workloads for which it uses them.

*Tools.* Account-level tools share the prefix `accounts_`. Those named in the listing include:

- `accounts_customers_summary_v3`
- `accounts_financials_forecast_v3`
- `accounts_financials_revenue_by_region_post_v3`
- `accounts_financials_revenue_rnd_timelines_v3`
- `accounts_get_skills_architecture_v3`
- `accounts_hiring_timeline_v3`
- `accounts_talent_flow_workforce_trends_v3`

*Access.* The connector only reads. It fetches Draup data and makes no changes to the user's Draup account. Each user's access follows that user's own Draup subscription and permissions.